Three labels rank the problems that a spreadsheet audit turns up: Critical, Warning and Info. They separate wrong output from risky construction and from matters of style or best practice, in that order. The scale is defined by audit-xls, the spreadsheet-auditing skill that Anthropic includes in the earnings-reviewer agent plugin of the anthropics/financial-services repository on GitHub.